HTML and SVG file previews in Cowork changed in three ways with Claude Desktop v4.16336.0 (2026-11-03). Alert, confirm and print dialogs were removed, including those triggered by buttons that the user clicks in the page. A previewed page became able to start a download only shortly after a click inside it. Finally, a hung preview no longer stayed on screen under the next file's name, nor kept running after it closed.